# Worked example: a forged header and the Anthropic rate-limit tier

Consider an authless hosted MCP server, one that takes no token, using the rate limiter from the abuse-protection reference of the `build-mcp-app` skill in Anthropic's `mcp-server-dev` plugin. The limiter compares `req.ip` with Anthropic's egress ranges, one of which is `160.79.104.0/21`. It assigns either the shared bucket `"anthropic"` or a per-address bucket `"ip:<addr>"`, and it answers with HTTP 429 plus `Retry-After` once the bucket runs out.

Direct-connect clients such as Claude Desktop and Claude Code come from the user's own machine, so each normally lands in a per-address bucket. The scheme depends on `req.ip` being right, and `req.ip` honours the `X-Forwarded-For` header only when `app.set('trust proxy', N)` has been set.

Suppose the operator writes:

```ts
app.set('trust proxy', true)
```

The value `true` trusts every hop. A direct client can now send this header:

```
X-Forwarded-For: 160.79.108.42
```

That address falls inside `160.79.104.0/21`, so the client claims the Anthropic tier instead of its own per-IP bucket. The reference's rule is "**never `true` in production**".

The fix is to count the trusted hops in the deployment and set exactly that number. Behind a single load balancer the setting is:

```ts
app.set('trust proxy', 1)
```

Where traffic passes through Cloudflare and then an origin load balancer, there are two trusted hops:

```ts
app.set('trust proxy', 2)
```